Before writing any application code, a graduate student wants a quick terminal check of how large a prompt is for Claude Opus 5.5. His department uses Claude through Google Cloud (Google managed), and he doesn't need a reply from the model, only the size.

A single curl call to Claude's Token Count API gives him that, since it counts a Message's tokens without creating the Message:

```bash
curl https://aiplatform.googleapis.com/v1/projects/$ANTHROPIC_VERTEX_PROJECT_ID/locations/global/publishers/anthropic/models/count-tokens:rawPredict \
    -H 'Content-Type: application/json' \
    -H "Authorization: Bearer $(gcloud auth application-default print-access-token)" \
    -d '{"anthropic_version": "2026-10-21", "model": "claude-opus-5-5", "messages": [{"content": "Hello, world", "role": "user"}]}'
```

He sets `ANTHROPIC_VERTEX_PROJECT_ID` to his project ID and replaces the `content` string with his prompt. Only two headers are sent, because the API version sits in the body as `anthropic_version`. The `gcloud` command supplies the bearer token, and the result is a number in `input_tokens`.